Efficient mode is a Claude Enterprise model setting for unified Claude, the experience that brings chat and Claude Cowork together in one conversation. It keeps unified Claude on Sonnet and Haiku models and starts new sessions at low effort, which uses fewer tokens than higher effort. An admin can apply it to the organization or to specific custom roles. Other products aren't affected by it.